Every librarian in a city library system swears that their Claude work belongs to a project, yet the February 2027 report has rows with no project. The developer suspects a bug in the export. Claude Platform's usage and cost reports (beta, header `analytics-usage-cost-2026-08-24`) are behaving as designed, because two kinds of usage can have no project when they occur. One is usage from before a session was added to a project. The other is usage in some sessions, such as a Cowork session started on claude.ai or a chat in Chat and Cowork unified, which brings Cowork's features into claude.ai chat.

Such usage stays in the rows with no project, so the export should keep a line for it when grouping with `group_by[]=claude_project_id`. The exception is unassigned usage from before December 15, 2026 (UTC), which can be listed under a project.